# Worked Example: One Fitness Question Through Claude's Web Search Tool

A fitness app wants answers grounded in current research. Claude has a built-in web search tool for this purpose: it lets Claude search the internet for current or specialized information when answering a user. Following the Python setup in the Claude Academy course "Claude with Google Cloud's Vertex AI", the developer puts this schema in the request's tools list:

```python
web_search_schema = {
    "type": "web_search_20250305",
    "name": "web_search",
    "max_uses": 5,
    "allowed_domains": ["nih.gov"]
}
```

The developer chose `allowed_domains` because the app wants authoritative sources. Listing nih.gov means Claude searches a trusted government health site instead of random fitness blogs that may carry unreliable information.

A user then types, "What's the best exercise for gaining leg muscle?" The app does not tell Claude to search. With the schema present, Claude decides automatically on the basis of the question, and this one might lead it to look for current fitness research.

Suppose Claude does search. The response then contains several block types: `TextBlock`, `ServerToolUseBlock`, `WebSearchToolResultBlock`, `WebSearchResultBlock` and `CitationsWebSearchResultLocation`. The developer starts with the first two. A `TextBlock` is where Claude explains what it is doing. The `ServerToolUseBlock` reveals the exact query Claude searched with, so the developer can see how the leg muscle question was turned into a search. The other three types hold the set of results, the individual results, and the citations behind Claude's statements, in that order.